A likely first guess for reading Claude batch output in C# is a call named `Results`, and that guess is wrong: the Anthropic C# SDK has no such method under `client.Messages.Batches`. To get the output of a batch from the Message Batches API, pass the batch's identifier, `batch.ID`, to the method that does exist, `ResultsStreaming`.

```csharp
// Correct method name in the C# SDK
var results = client.Messages.Batches.ResultsStreaming(batch.ID);
```